**Q: I keep seeing draft-response mentioned alongside Anthropic's plugins. What is it, and where does it live?**

It is a skill in the customer-support plugin, which Anthropic publishes in its GitHub repository anthropics/knowledge-work-plugins. Its file is `customer-support/skills/draft-response/SKILL.md`. The skill's job is to draft a professional, customer-facing response tailored to three things: the situation, the customer relationship and the communication context. The plugin was designed primarily for Cowork, Anthropic's agentic desktop application, though it also works in Claude Code. You install it with these commands:

```
claude plugin marketplace add anthropics/knowledge-work-plugins
claude plugin install customer-support@knowledge-work-plugins
```